**What "open" means for a workflow run**

"Open" describes a workflow run between two events in Claude Managed Agents (beta): its `workflow_run.created` event and its `workflow_run.status_ended` event. A workflow run is one execution of a program that an agent writes to run many agents. The term covers both the running state and the idle (paused) state, so a run that has paused at the session's budget still counts as open. A session can have several runs open at the same time.